**Q: I was going to set our Claude task budget to the average tokens a task uses. Sensible?**

The average is not the recommended starting point. Measure per-task token spend with no budget in place, take the 99th percentile of those figures, and begin there. Then test higher or lower values against your eval.

Two limits apply at the low end. A budget below the documented floor is rejected, and a very tight budget can produce refusal-like behavior from the model. Keep in mind that a task budget is advisory: the model sees it and paces itself, but is not stopped by it, so check adherence as you test. The feature is in beta and is not available on every current model.